**Q: Can `/claim-chart` serve or file the finished chart for me?**

No. The `/claim-chart` skill in Anthropic's claude-for-legal `litigation-legal` plugin does not serve, file or sign anything. Every output it produces is a draft, and an attorney is the one who serves and files. The skill writes the chart as markdown, CSV, and Excel or Sheets files in a `claim-charts/` folder, each carrying a work-product header. The spreadsheet also carries a notice that reads, "Nothing in this chart has been filed or served; it is a draft for attorney review." If the configured user role is Non-lawyer, the skill adds a warning that an attorney in the relevant jurisdiction must review the chart before any legal use.